A privacy program manager at a retail company keeps receiving descriptions of new features from product teams, and each one raises the same first question: does this need a formal privacy assessment at all? The use-case-triage skill answers that question. It belongs to the privacy-legal (Privacy Counsel) plugin in Anthropic's GitHub repository anthropics/claude-for-legal. The skill quickly determines whether a data processing activity needs a PIA (privacy impact assessment), needs a mandatory GDPR DPIA (data protection impact assessment), or can proceed. Along the way it surfaces conflicts with the company's privacy policy and routes the manager to the right next step. She describes each feature after the `/privacy-legal:use-case-triage` command and gets a sorting decision. Like every output of the plugin, that decision is a draft for attorney review, not a legal conclusion.